`"enabled": false` inside `default_config` switches off the built-in tools of `agent_toolset_20260401`, the prebuilt toolset in Claude Managed Agents, unless a `configs` entry opts one back in with `"enabled": true`. This `tools` array enables only `bash` and `read`, and sets `auto`, where the server evaluates each call, as the default permission policy:

```json
{
  "tools": [
    {
      "type": "agent_toolset_20260401",
      "default_config": { "enabled": false, "permission_policy": { "type": "auto" } },
      "configs": [
        { "name": "bash", "enabled": true },
        { "name": "read", "enabled": true }
      ]
    }
  ]
}
```